# Cross-session messaging in Claude Code

A developer often has several Claude Code sessions open at once, each on its own task. Cross-session messaging is the feature that lets Claude list those other sessions and deliver a message from one to another. The target can be on the same machine, on a different machine, or in the cloud. Two situations show the purpose. If an edit in one session breaks something a second session is building on, Claude can warn the second session before the developer notices. If one session works out the answer to a question that has another session blocked, Claude can pass the answer across.

**What a message is.** It is a piece of text that one Claude writes for another. The sender's conversation history and files never travel with it. Moving an entire conversation or its context is a different job, done by resuming the session.

**How it is sent.** Two tools do the work. `ListAgents` is how Claude discovers the target session, and `SendMessage` is how it sends. Both belong to Claude, and the user never calls either one. Claude can decide to send without being asked, and the user can also prompt for a message.

**Where it works.** The minimum Claude Code version depends on the platform:

| Platform | Minimum version |
|---|---|
| macOS | v2.1.224 |
| Linux, including Linux inside WSL 2 | v2.1.224 |
| Native Windows | v2.1.234 |

Provider requirements apply in addition to the version. Once a session satisfies the requirements, messaging is already on, and there is no switch or setting to enable.